A freelancer building a video library from a yoga studio's recorded Zoom classes notices that the permission names repeat with different endings, and wonders whether he can assume every ending exists for every call. He mostly can, with exceptions. In the granular scopes reference of the partner-built Zoom plugin (Anthropic's knowledge-work-plugins repository), Zoom Cloud Recording's granular OAuth scopes, the per-endpoint permission names, all begin with `cloud_recording`. Most endpoints are listed in three forms:

```
cloud_recording:read:list_recording_files
cloud_recording:read:list_recording_files:admin
cloud_recording:read:list_recording_files:master
```

Three endpoints break the pattern. Getting a meeting transcript and deleting a meeting or webinar transcript have a base form and an `:admin` form but no `:master` form. Listing an account's recordings has `:admin` and `:master` forms but no base form. For those calls he copies the listed names instead of guessing a suffix.